**`PATH` with a folder inside the checkout**

`PATH` keeps a Claude Code watch from starting when it holds a folder located inside the checkout. A watch is Claude's ongoing work on a pull request, begun after `/ship`'s review or with `/steward`. Such a folder gets there, for example, when you activate a Python virtual environment kept in the checkout, or start `claude` through `npx` or a package script. For a session without it, deactivate the virtual environment if you use one, and start Claude Code directly:

```
deactivate
claude
```